An integration engineer at a property-management company, Wen, gives Claude a large catalog of tools and lets it look up the ones it needs. She wants to record which tools each lookup turned up. In the beta Claude Messages API, that information sits in the `tool_search_tool_result` block, which requires `content` and `tool_use_id` and accepts an optional `cache_control`. A successful search has `content` of type `tool_search_tool_search_result`, with a `tool_references` array of tool reference blocks that each give a `tool_name`.

```json
{
  "type": "tool_search_tool_result",
  "tool_use_id": "srvtoolu_abc123",
  "content": {
    "type": "tool_search_tool_search_result",
    "tool_references": [
      {"type": "tool_reference", "tool_name": "lookup_lease"}
    ]
  }
}
```

A failed search is a `tool_search_tool_result_error` instead. It has an optional `error_message` and an `error_code` of `invalid_tool_input`, `unavailable`, `too_many_requests` or `execution_time_exceeded`. Wen's logger should check the inner `type` before reading `tool_references`.